Claude Opus models differ in their minimum cacheable prefix, the length a prompt prefix needs before prompt caching will store it.

| Model | Minimum |
|---|---:|
| Claude Opus 5.6, Claude Opus 5.5, Claude Opus 5 | 512 tokens |
| Opus 4.8 | 1024 tokens |
| Opus 4.7 | 2048 tokens |
| Opus 4.6, Opus 4.5 | 4096 tokens |
| Opus 4.1, Opus 4 | 1024 tokens |

Read from the bottom up, the figure rises to 4096 before it drops, so it doesn't shrink steadily across generations. Confirm the 512-token values in the prompt caching docs before depending on them.